On Wednesday, an enterprise account director named Marcus meets his company's largest customer, and five people from that customer are on the invite. He knows two of them well and wonders whether his prep notes will cover the other three or only the person who sent the invitation.

Marcus gets his notes from the weekly-prep-brief skill in the partner-built Common Room plugin, part of Anthropic's knowledge-work-plugins repository. The skill's briefing guide tells Claude to set research depth by account type. For a strategic account, described as large with high ARR (annual recurring revenue), the depth is "Full — account + all attendees". Claude is to research the company itself and every attendee, so all five people are covered. By comparison, the guide's Standard depth covers only an abbreviated account summary and the key attendee.